The Code of Conduct for anthropics/claude-tag-plugins on GitHub names five examples of unacceptable behavior. The first is the use of sexualized language or imagery, along with sexual attention or advances of any kind. The second covers trolling, insulting or derogatory comments, and personal or political attacks. Harassment, whether public or private, is the third. The fourth is publishing other people's private information, such as a physical or email address, without their explicit permission. The list closes with other conduct that could reasonably be considered inappropriate in a professional setting.